**Can someone paste a working cURL for the latest thing that happened in our Claude org?**

Use the Compliance API's Activity Feed with `limit=1`, which returns the most recent activity event in your organization:

```bash
curl --fail-with-body -sS \
  "https://api.anthropic.com/v1/compliance/activities?limit=1" \
  -H "x-api-key: $ANTHROPIC_COMPLIANCE_ACCESS_KEY" \
  -H "anthropic-version: 2026-10-21"
```

The key goes in `x-api-key` and must carry the `read:compliance_activities` scope. On success you get a JSON object with four fields: `data`, which is an array of `Activity` records, plus `has_more`, `first_id`, and `last_id`. The event you asked for is the record inside `data`.

This host and header apply to organizations with a Compliance Access Key or an Admin API key. Claude Platform on AWS and Claude Models on Google Cloud (Anthropic managed) organizations use their platform's base URL and credentials instead.